**Deciding how a workbook gets delivered**

A platform lead is mapping which parts of an earnings workflow apply when the agent runs as a managed agent and which apply at an analyst's desk. He asks when the agent should hand over a finished file and when it should edit cells in an open spreadsheet.

In the earnings-reviewer plugin of Anthropic's financial-services repository, the xlsx-author skill covers the first case. Two conditions define it. The run is headless, which the skill labels managed-agent or CMA mode, and the Excel workbook has to be delivered as a file artifact, a saved file that can be picked up afterwards. The alternative, editing a live workbook, goes through the tools named `mcp__office__excel_*`. For his managed-agent deployment with a workbook as the deliverable, xlsx-author is the skill that applies.